**A calendar question that carries every tool definition**

When a user asks a Claude API assistant about a meeting time, the definitions of its unrelated tools are input the model reads for nothing. Deferring those definitions keeps them outside the context, and the model loads only what the request calls for. Input tokens go down, though a further call or more tokens in another place may follow. The feature providing this is tool search.